**Q: I thought changing effort partway through a Claude conversation always throws away the prompt cache. Is there a way around that?**

That holds for top-level effort: changing it mid-session invalidates the cache. Per-message effort is different. It lets your application change Claude's effort between user turns while keeping the cached prefix. It isn't accepted everywhere, so confirm support for your setup first, along with when a change takes effect and how long it holds.

Use it when your effort sweep, the comparison of effort levels on your own sample, gives a mixed curve, meaning some tasks flip between settings and others don't. Routine turns then run at the lower setting, and only the turns that need more effort get it. Validate the arrangement on your eval like any other tradeoff.